A Slack group direct message has an ID of the same form as a channel's. When Claude is used in one, the Claude Tag API (beta, Claude Enterprise organizations only) treats it as set up, like a channel: it gets an ID, shows up in lists, and can be read. No field identifies it as a group direct message. The error message that comes with a rejected change does say so.